The on-call engineer at a logistics company keeps getting paged at night, only to find that the route-planning agent finished its work normally. The pager is wired to the notification that a Claude Managed Agents session has ended, on the assumption that it signals a crash.

That webhook, `session.status_terminated`, is not an error-only signal. It fires whenever a session ends, on completion or on error. A handler that treats every delivery as a failure will raise alarms for successful runs.

Webhook payloads carry only the event type and resource IDs, so the handler should fetch the session's current state before deciding what to do. In Python, with `event` returned by `client.beta.webhooks.unwrap()`:

```python
data = event.data
match data.type:
    case "session.status_terminated":
        session = client.beta.sessions.retrieve(data.session_id)
```

The paging decision then rests on what the backend fetches, not on the event's arrival.